`workspace_ids` is plural and `"workspace_id"` is singular, and the Anthropic Python SDK uses both in `client.beta.organization.analytics.usage.list`, the beta-namespace usage call of Claude Platform's Usage and Cost Analytics API. The plural name is an argument that takes a list of `wrkspc_` IDs. The singular name is a string placed in the `group_by` list. Returned rows nest the workspace ID under `row.group` and the token count under `row.usage`.

```python
rows = client.beta.organization.analytics.usage.list(
    starting_at="2026-09-01T00:00:00Z",
    ending_at="2026-09-08T00:00:00Z",
    time_bucket_width="1d",
    workspace_ids=["wrkspc_01JwQvzr7rXLA5AGx3HKfFUJ"],
    group_by=["workspace_id"],
)
for row in rows:
    print(row.group.workspace_id, row.usage.total_tokens)
```